The Telegram group for Kenji's amateur astronomy society has gone quiet. He would like members to talk about the telescopes they started with, but he does not want anyone to feel pushed into replying, and he does not want off-topic chatter.

One skill in Telegram Posts Skills - Automations.app, a plugin listed on the Claude marketplace, addresses this: `telegram-group-discussion-prompt`. It drafts four kinds of opener for Telegram: group discussion starters, community questions, member Q&A openings, and linked channel discussion prompts. Kenji's telescope topic could go out as a discussion starter or a community question. If an experienced member offered to answer beginners, a member Q&A opening would fit instead. The drafts are meant to invite relevant voluntary participation, which matches both of his concerns: replies should relate to the topic, and members choose whether to join in.